A budget officer opens a new per-person spending report and sees that one employee apparently spent $288 in a week. A colleague's script had copied the number straight into a dollar column.

The number came from the `/gateway-api/v1/organizations/analytics/cost` path of the Claude for Government Analytics API, which is in beta. There, `amount` and `list_amount` are estimated cost in US cents, sent as strings:

```json
"cost": {
  "currency": "USD",
  "amount": "288.678000",
  "list_amount": "288.678000",
  "requests": 73
}
```

That row is about $2.89. The script needs to convert the string to a number and divide by 100 to get dollars. One column is enough, because `list_amount` equals `amount`. The officer also labels the column as estimated: the figure is an estimate, not the agency's invoice.